On her first day with a C++ project that captures shared screens from Zoom calls, a junior engineer named Mei opens an empty file and asks what belongs at the top of it.

The screen share raw data capture example in the partner-built Zoom plugin, found in Anthropic's knowledge-work-plugins repository, lists five required headers for the Zoom Meeting SDK for Windows:

```cpp
#include <meeting_service_interface.h>
#include <meeting_service_components/meeting_sharing_interface.h>
#include <meeting_service_components/meeting_recording_interface.h>
#include <rawdata/zoom_rawdata_api.h>
#include <rawdata/rawdata_renderer_interface.h>
```

One header sits at the top level, two are under `meeting_service_components/` and two are under `rawdata/`. The recording header appears even though Mei only wants screen frames. The capture flow calls `StartRawRecording()` on the recording controller, a step required for raw data access, alongside the share controller that lists who is sharing and the renderer that subscribes to the frames.